For a unit test of her model-picker component, Mei needs a fixture that looks like a real Claude model entry. Her first draft used a single `name` field for both the label on screen and the identifier.

The Claude API's List Models endpoint (beta, `GET /v1/models`) keeps those apart. Its example response contains this model, trimmed here to five fields:

```json
{
  "id": "claude-opus-5-5",
  "display_name": "Claude Opus 5.5",
  "lifecycle": "active",
  "line": "opus",
  "type": "model"
}
```

`id` is the unique model identifier, and `display_name` is the human-readable name to show people. `lifecycle` gives the current stage: `active`, `deprecated` or `retired`. `type` is always `"model"`. `line` names the model line, `opus` for Claude Opus 5.5 in this example. Mei's component should read `line` from the response and never infer it from `id`; the field is `null` when a model belongs to no line.